**Is there a grace period after a Compliance API `DELETE`?**

*I'm used to APIs with a trash folder. How many days do I get to restore something deleted through the Claude Compliance API?*

None. Content hard-deleted through a Compliance API `DELETE` endpoint is not retained, the deletion is permanent, and no recovery window follows it. The caller of the endpoint controls when that happens.

Order your steps accordingly. In any workflow that might issue a hard-delete, such as one enforcing data loss prevention rules, retrieve the target content first, write it to your own archive, and only then send the `DELETE` request.